# Limit origin and automatic raises in List Effective Spend Limits

List Effective Spend Limits (`GET /v1/organizations/spend_limits/effective`) is a Claude API endpoint for Claude Enterprise organizations; Claude Console organizations cannot use it. An *effective* limit is the one a member resolves for a given period, and each row in the response's `data` array describes one such member and period pair.

The nine fields of a row fall into three groups. `actor` and `scope` describe who or what the row concerns. `amount`, `period_to_date_spend`, `currency` and `period` give the figures and the period they cover. `source`, `spend_limit_id` and `auto_raise` describe the limit behind the figures.

`source` names the scope from which the limit was inherited. Its `type` can be `user`, `seat_tier`, `rbac_group`, `organization_service`, `organization`, `workspace` or `usage_tier`. When the type is `user`, the member has a per-user limit of their own. A sample row shows that case, with the same object in both `scope` and `source`:

```json
{"type": "user", "user_id": "user_01WxYzAbCdEfGhJkMnPqRsTu"}
```

The value of `source` also governs `auto_raise`. Two conditions must both hold for that field to be an object: the `source` is the member's own per-user limit, and that limit has an automatic raise. In every other case it is `null`.

A populated `auto_raise` has three members. `expires_at` is an RFC 3339 datetime such as `"2019-12-27T18:11:19.117Z"`. It can lie in the past, because the raised amount stays until Anthropic reverts it some time later. `reverts_to` says what the revert does: `{"amount": "50000", "type": "amount"}` restores the earlier per-user amount, while type `inherited` removes the limit so that any inherited one applies again. `spend_limit_increase_request_id` holds the tagged ID (`slir_...`) of the automatically approved request.